Claude Models on Google Cloud (Google managed) offers Claude Opus 5.6 under the ID `claude-opus-5-6`, but not through regional endpoints. For code migrating from Claude Opus 4.6, Claude Opus 4.5 or Claude Opus 4.1, that makes the endpoint part of the migration. Requests to Claude Opus 5.6 have to use a global endpoint or a multi-region endpoint.